Nadia runs Claude Code with a hand-picked set of tools to explore a large repository. On an older native build she had named the two file-search tools in her list, yet they never showed up and no error explained why. She concluded that she had mistyped something and gave up.

Her spelling was fine. On native builds with embedded search, the names Grep and Glob used to be silently ignored when passed to the `--tools` flag. Claude Code 2.1.162 (June 3, 2026) changed that: explicitly listing Grep or Glob in `--tools` began providing the dedicated search tools on those builds.

To get them, Nadia updates to 2.1.162 or later and names Grep, Glob or both in her `--tools` list. The change concerns native builds with embedded search.